# Worked example: two sampling results around a weather lookup

A Model Context Protocol (MCP) server asks its client to sample a model on the question "What's the weather like in Paris and London?" and offers a `get_weather` tool. Offering `tools` requires that the client declared `ClientCapabilities.sampling.tools`. The exchange follows schema version 2026-07-28, which deprecates `CreateMessageResult` (SEP-2577) and keeps it for at least twelve months.

The client's first `CreateMessageResult` for `sampling/createMessage` packs two tool calls into a `content` array:

```json
{
  "role": "assistant",
  "content": [
    {"type": "tool_use", "id": "call_abc123", "name": "get_weather", "input": {"city": "Paris"}},
    {"type": "tool_use", "id": "call_def456", "name": "get_weather", "input": {"city": "London"}}
  ],
  "model": "claude-3-sonnet-20240307",
  "stopReason": "toolUse"
}
```

A `stopReason` of `"toolUse"` says that the model wants to use one or more tools. The server then sends a follow-up request whose messages include `tool_result` blocks for `call_abc123` and `call_def456`. The closing result is a single text block:

```json
{
  "role": "assistant",
  "content": {
    "type": "text",
    "text": "Based on the current weather data:\n\n- **Paris**: 18°C and partly cloudy - quite pleasant!\n- **London**: 15°C and rainy - you'll want an umbrella.\n\nParis has slightly warmer and drier conditions today."
  },
  "model": "claude-3-sonnet-20240307",
  "stopReason": "endTurn"
}
```

Its shape equals that of a reply with no tools at all, such as the text block "The capital of France is Paris." with `"endTurn"`, the natural end of the assistant's turn. Had sampling hit the token limit or a stop sequence, the standard values would be `"maxTokens"` or `"stopSequence"`. Provider-specific strings are also allowed, and the field may be omitted.

Before returning each result, the client should inform the user. This human-in-the-loop step lets the person inspect the response and decide whether the server may see it.